**`batch_tool` definition**

`batch_tool` is the name that the Claude Cookbook recipe published March 5, 2025 gave to its meta-tool for wrapping other tool calls on the Claude API. Its description is "Invoke multiple other tool calls simultaneously". The `input_schema` requires an `invocations` array, and every item in it is an object with two required strings: `name`, the tool to invoke, and `arguments`, the arguments to that tool. In Python:

```python
batch_tool = {
    "name": "batch_tool",
    "description": "Invoke multiple other tool calls simultaneously",
    "input_schema": {
        "type": "object",
        "properties": {
            "invocations": {
                "type": "array",
                "description": "The tool calls to invoke",
                "items": {
                    "type": "object",
                    "properties": {
                        "name": {
                            "type": "string",
                            "description": "The name of the tool to invoke",
                        },
                        "arguments": {
                            "type": "string",
                            "description": "The arguments to the tool",
                        },
                    },
                    "required": ["name", "arguments"],
                },
            }
        },
        "required": ["invocations"],
    },
}
```